**Sibling subdomains that don't block publishing**

On the standard Linked billing publishing path, a homepage on `app.example.com` doesn't cover a redirect URI on `auth.example.com`, and moving the homepage to `example.com` covers both. An organization that pays by Anthropic invoice, without prepaid credits, can leave the two sibling subdomains as they are and publish. In the Claude Platform OAuth beta this organization has invoiced billing, and its apps are outside the publishing rule for redirect URIs.